**I'm drafting the request schema for a strict gateway in front of the Claude API, and unknown fields get rejected. What has to be in it so that callers can opt into `"drop_block"`?**

Two entries are needed, one for the body and one for the headers:

- the `thinking.block_binding` field
- the beta value `thinking-binding-controls-2026-08-01` inside the `anthropic-beta` header

Without both, your users can't choose `"drop_block"`. They want it because, on Claude models with preserved thinking, a thinking block fails the prefix check once the history before it has changed, for example after their own code summarizes older turns. Sending `"drop_block"` is the alternative to removing that thinking themselves.

Don't permit the field alone. A request that carries the setting with the beta header removed gets a 400 error.